**Timeline of INC-2101, a fictional cart incident**

The events below never happened. They come from `2026-02-11-INC-2101-cart-n-plus-one.md`, one of the mock incident records kept in `memory-seed/incidents` in the "Ship Your First Managed Agent" workshop. Anthropic publishes the workshop in the GitHub repository anthropics/cwc-workshops as a sample that is not maintained and does not accept contributions. Its setting is an invented e-commerce stack, and this record, dated 2026-02-11, covers a problem with cart p99 (99th-percentile) latency. The cause was an N+1 query, the pattern in which a database is queried once for every item instead of once in a batch.

**The refactor.** Commit 5d0c7aa moves a batched `cart_items` query into a per-cart loop. Where each request used to send one query, it now sends one per item.

**The incident.** Cart p99 latency suffers, and the problem is recorded as INC-2101.

**The fix.** The team reverts commit 5d0c7aa. According to the record, "Recovery took four minutes."

**The follow-up.** A preventive task is assigned to storefront as owner. It calls for a query-count regression test, a check on how many queries a handler issues, to run in CI (continuous integration). The test is meant to cover two sets of handlers, checkout and cart.

**April.** The test has not shipped. The record closes by marking the follow-up as still open as of April, so the revert resolved the fictional incident while the planned CI test for checkout and cart remained unbuilt.